**Q: My Streamable HTTP MCP server answers every protocol error with HTTP 200 and a JSON-RPC error body. Fine for 2026-07-28?**

No. The 2026-07-28 revision of the Model Context Protocol (MCP) specification defined HTTP status codes for protocol errors on the Streamable HTTP transport (SEP-2575). Servers MUST return `404 Not Found` for a method they do not implement. They MUST return `400 Bad Request` in two cases: when a request lacks a required `_meta` field, and when a request needs a client capability that was not declared. In this revision every request carries its protocol version and client capabilities in `_meta`, under `io.modelcontextprotocol/protocolVersion` and `io.modelcontextprotocol/clientCapabilities`.